**Q: I have `Bash(pnpm dlx *)` in my allow rules, so Auto mode in Claude Desktop's Code tab should wave every `pnpm dlx` command through, right?**

That rule stopped counting in Claude Desktop v6.28899.2 (2026-11-19). Auto mode in Code was changed to ignore allow rules that run any package, leaving its safety check to decide those commands. The change covered `pnpm dlx`, `npm exec`, `yarn dlx`, `bun x` and `pnpx`. A rule that names the package kept working:

```
Bash(pnpm dlx *)
Bash(pnpm dlx cowsay:*)
```

Auto mode ignores the first rule because it matches any package, and honors the second because it names `cowsay`. Replace the wildcard with one rule for each package that you want allowed.